Cheaper tokens caught the eye of a developer whose astronomy-club app plans observing nights with Claude Opus 4.7. The app makes the model call a weather function on every request and otherwise leaves settings at their defaults.

The price news is correct: Claude Opus 5.6 costs less per token than Claude Opus 4.7, and less than Claude Opus 4.8 as well. From either model, these changes come along, among others:

- Thinking is always on with Claude Opus 5.6.
- The default effort is lower. Claude Opus 5.6 defaults to `medium`, which affects an app that never set an effort level.
- A tool call can't be forced. The `tool_choice` type must be `auto` (the default) or `none`.

So after setting the model to `claude-opus-5-6`, the developer removes the forced weather call and requests it in the prompt instead.